**Create Agent (Claude API, Managed Agents)**

Create Agent is the Claude API endpoint that creates a new agent in Claude Managed Agents. It is called with the `POST` method at the path `/v1/agents`. The endpoint is in beta, and every request to it must include the value `managed-agents-2026-04-01` in the `anthropic-beta` header. The agent's configuration goes in the request body.

```http
POST /v1/agents
anthropic-beta: managed-agents-2026-04-01

{"model": "claude-opus-5-5", "name": "Release notes writer"}
```